**What applications demand before anything else**

Federal awards call for a Unique Entity ID (UEI), federal contracting uses a CAGE code, and a lapsed SAM.gov registration disqualifies an applicant instantly. Nearly all applications ask for an EIN, nearly all foundation applications carry the 501(c)(3) determination letter, and most states require charity registration before an organization solicits funds. Eligibility also depends constantly on legal name and entity type. These are the reasons that the grant-rfp-writer skill, in Anthropic's Small Business plugin, gives for storing each item, including the SAM.gov expiry, under identity and registration in its organization profile.